Before a weekly team review, a sales manager wants to see which deals are open, which companies and contacts they involve, and which meetings are tied to them. He would rather not jump between several windows to assemble the picture.

The Clarify plugin in the Claude marketplace addresses this for teams whose CRM (customer relationship management system) is Clarify. According to its listing, users can query deals, companies, people and meetings without switching apps. The listing also says that users can retrieve, create and update records, analyze their pipeline, meaning the set of deals in progress, and generate insights, all through conversation. With Clarify connected, the manager can ask Claude in plain language about his deals, ask for an analysis of the pipeline, and request an update to a record in the same conversation.